DirectBooker says its plugin for Claude finds rates for two kinds of property. The first is independent and boutique hotels. The second is hotels from all major hotel brands worldwide, and DirectBooker names six of them as examples: Best Western, Choice, Hilton, Hyatt, Marriott and Radisson. Its listing follows those names with "and more", so the six are not the full set.